`certificates.setupTokenSecret` is the Helm value tied to the setup token Secret of a Claude Enterprise MCP tunnel install. It stays in place after you delete that Secret, for example with `kubectl -n mcp-tunnel delete secret tunnel-setup` once setup has passed. Later upgrades and syncs of the install work without the Secret, so its absence doesn't call for removing the value.